The PicPay plugin, listed on the Claude marketplace at claude.com/marketplace/plugins/picpay, includes three Pix tools among its 17, each identified by the prefix `pix_`:

```
pix_contacts_list
pix_keys_list
pix_limits_get
```

Their names refer to Pix contacts, Pix keys and Pix limits respectively. Two of the three end in `_list`, and the limits tool ends in `_get`.